Podcast producers use a show-notes generator that records one author model per draft, captured when streaming begins. An engineer asks whether a single streamed draft could have two authors.

It can when the request uses server-side fallback, the beta feature that retries a refused request on another model inside the same API call (header `server-side-fallback-2026-07-01`, on the Claude API and Claude Models on Google Cloud (Anthropic managed)). The second model may take over after text has already arrived, so one model starts the draft and another continues it.

Any app that labels or logs which model wrote a response needs to watch for that handover. It shows up as a content block of type `fallback`, and the block's `to.model` value names the model that takes over.